# Decision Guide: Which Claude for Teachers Workflow Fits Your Need?

Anthropic's Claude for Teachers aims to make teachers more effective in two ways: by planning differentiated lessons (work tailored to each group of students) from existing class data, and by coaching a teacher based on each day's lesson. It is free for verified US K-12 educators. Two example workflows show the two uses.

| | Understand My Classroom, Build Tomorrow | Every Day at Four |
|---|---|---|
| Teacher shown | High school | Elementary school |
| How it starts | Handing Claude one folder | One spoken brief |
| Main input | Scores, attendance, grouping notes | The day's lesson |
| Purpose | Understanding the class and planning differentiated lessons | Recurring coaching on teaching |

**Follow "Understand My Classroom, Build Tomorrow" when your question is about your students.** If you hold scores, attendance and notes on how students are grouped, put them in one folder and give it to Claude. It forms a picture of the classroom from those records and plans lessons for the different groups.

**Follow "Every Day at Four" when you want regular feedback on your own teaching.** A single spoken brief is enough to start the routine, which Claude then runs every school day at four in the example. This workflow also suits a teacher who wants the next day's plan drafted without being present: Claude writes it, including supports for English language learners, while the teacher is elsewhere, for instance on the drive home.